**Q: I once stashed a long prompt with `Ctrl+S` inside a Claude Code background session, came back much later, and it was gone. Is stashing still that fragile?**

Not since v2.1.257. Before that release, the stash lived only in the session's running process. It was lost when the session went idle long enough for its process to stop, or when the session was stopped and then reopened.

Claude Code v2.1.257 began keeping a prompt stashed with `Ctrl+S` inside an opened background session with the session itself. After the session's process is stopped and started again, pressing `Ctrl+S` restores the prompt. This is the `Ctrl+S` you press inside the opened session's conversation, which you can reach from agent view (`claude agents`, in research preview).